`./start.sh` starts the sandbox side of a claude-quickstarts self-hosted sandbox poller demo and is left running. It builds the image first, and healthy output ends with `polling env=env_...`; in `openshell/` it exits before the build if no gateway answers. A Managed Agents session is then created from a second terminal, using IDs read from `claude-lock.json`:

```
ant beta:sessions create ... --initial-event ...
```

The `docker-memory/` demo adds `--resource "{type: memory_store, ...}"` to that command.